Weeks after sending a batch of translated contracts from a chat with Claude, a freelance translator gets a message from the client asking about the files. He wants to find a record of what he sent, and he also wonders how long such a link lasts.

Because he used the WeTransfer plugin for Claude, the answer lies in his own WeTransfer account. Every transfer made through the plugin is created in the user's own account, so it appears in his transfer history. It also follows the limits and the expiry of his WeTransfer plan. To check what went out, he looks in that history. To know how long a transfer stays available or what limits apply to it, he looks at the terms of his plan.